A valid signature on a Claude Managed Agents session could be abused after the first reply: a person holding workspace credentials sends the session a new message, and the following idle event carries their text into Slack. The Slack bridge in Anthropic's claude-quickstarts closes this by removing the signature from metadata after delivery, or after concluding that delivery will never happen, and by refusing idles that come later. Only a failure that can be retried keeps it, since the retry needs something to verify. This makes the route signature, `slack_route_sig`, single-use.